Full coverage, a final merge of results and a verification step are all unguaranteed when Claude orchestrates a task one turn at a time. That is how the subagent pattern of the Claude Agent SDK works: Claude leads, and on each turn it picks what to hand to the workers it spawns. On a ten-claim fact-check, for example, the pattern does not ensure that all ten claims are delegated, that the verdicts are combined, or that any verdict is double-checked.